The response to a compaction request on the Claude API (beta, `compact-2026-09-04`) carries the summary block but says nothing about whether thinking in kept turns, the turns you send after that block, remains valid. On a model with preserved thinking such as Claude Fable 5.1, the answer appears on the first request made after the block has replaced the summarized messages. Tests of kept thinking should put their assertions on that follow-up request.